# Worked example: reading one member's estimated cost in Claude for Government

An analyst calls `/gateway-api/v1/organizations/analytics/cost` on the Claude for Government Analytics API (beta) with `group_by[]=actor` and receives this row, shortened to three `group` fields:

```json
{
  "starting_at": "2026-10-31T00:00:00Z",
  "ending_at": "2026-11-07T00:00:00Z",
  "group": {
    "product": null,
    "model": null,
    "actor": {
      "type": "user_actor",
      "user_id": "usr_00000000-0000-0000-0000-000000000000",
      "name": "Carol Demo",
      "email_address": "carol@agency.example.com",
      "deleted": false
    }
  },
  "cost": {
    "currency": "USD",
    "amount": "288.678000",
    "list_amount": "288.678000",
    "requests": 73
  }
}
```

**The period.** The two timestamps at the top mark the UTC span that the row covers.

**The nulls.** `product` and `model` are `null` because the request grouped only by member. A `group` field is also `null` when the usage carries no value for it.

**The money.** Carol's usage came to about $2.89, not $288. `amount` is a string in US cents, and `list_amount` holds the same value. The number is an estimate and is not the invoice.

**What the money leaves out.** `amount` covers usage on self-managed tiers only. If the agency buys seats, the seat price already pays for usage on Anthropic-managed tiers, so that usage contributes `0` to `amount`. It still shows up in the API's token and request figures, which means a member can have many requests and no estimated cost.

**Next month's report.** If Carol is deactivated or moved to a different organization, `deleted` will read `true`. After a move, her `name` and `email_address` come back as `null`, but her `user_id` stays. The analyst therefore matches rows across reports on `user_id`, since it is the identifier that survives a move.